"Where can this thing live once it's off my laptop?" asks Kwame, who manages IT for a chain of dental offices and has been running a chat bot locally through ngrok. The Zoom plugin's chatbot setup example, from Anthropic's knowledge-work-plugins repository, names five cloud options for hosting a Zoom Team Chat bot: Heroku, AWS Lambda, Google Cloud Run, Digital Ocean App Platform and Vercel. Vercel is listed with a condition, which is that the bot runs there with serverless functions.

The example presents these as options without ranking them. Whichever of the five Kwame picks, the same production requirements apply. The bot needs an HTTPS endpoint and a publicly accessible URL, and the Bot Endpoint URL in Zoom Marketplace, the address to which Zoom sends the bot's events, has to be updated to the production URL.